**Q: What happens if I run the claude-for-legal law-student setup again after stopping halfway, or after finishing it?**

A: The cold-start-interview skill reads `~/.claude/plugins/config/claude-for-legal/law-student/CLAUDE.md` and acts on which of four states it finds:

- **The file does not exist.** The interview starts.
- **It contains `<!-- SETUP PAUSED AT: -->`.** The skill has Claude greet you and offer to resume from that section.
- **It has `[PLACEHOLDER]` markers but no pause comment.** The template was never completed, so you are offered a fresh start or a resume from wherever the placeholders begin.
- **It is populated, with no placeholders and no pause comment.** The plugin counts as already configured, and the interview is skipped unless you pass `--redo`.